`output_config.effort` (Java and PHP: `outputConfig.effort`; C# and Go: `OutputConfig.Effort`) sets the effort level of a Messages API request, and it is worth retesting on Claude Opus 5.6. A given level does not correspond to the same amount of thinking on every model. The recommended method is to start at `medium`, try several levels, and compare quality, cost, and latency. Run the comparison on your own tasks.